When a user needs prices, odds or stats, wants a data search or an online lookup, or wants to call a paid API, the request may run through a service that charges for access. The Circle Skills plugin in the Claude marketplace has a skill for these requests and for any paid service used with automatic USDC payment. The listing names it pay-via-agent-wallet.